**No billing role for service accounts**

A service account cannot be given `workspace_billing` in a workspace. When one is added through `POST /v1/organizations/service_accounts/{service_account_id}/workspaces`, the choice is among `workspace_user`, `workspace_restricted_developer`, `workspace_developer` and `workspace_admin`. This four-value set is the type `BetaNoBillingWorkspaceRole`, and it is the type of the `workspace_role` body parameter in the Claude API's beta method Add Workspace To Service Account.